Files and live Claude API resources managed by `ant apply` can drift apart from either side. When a resource is still listed in the `claude-lock.json` lockfile although its declaring file is gone, the flag that removes it is `--prune`. When someone edited, archived, or deleted a resource outside the files, in the Claude Console for example, and you want to apply anyway, the flag is `--force`.